A CTO at a games studio sees one total for active Claude users and wants to know how many are coding, how many are chatting and how many are designing.

The Claude API's Get Activity Summaries endpoint (`GET /v1/organizations/analytics/summaries`) offers optional per-product counts. The prefixes include `chat_` for claude.ai chat, `claude_code_` for Claude Code and `claude_design_` for Claude Design. Each prefix comes as a `daily_`, `weekly_` (7-day rolling window) and `monthly_` (30-day rolling window) `active_user_count`, giving names such as `claude_code_daily_active_user_count` and `chat_monthly_active_user_count`.

These fields are omitted from the response while the per-product breakdown is not enabled for the organization. The studio's reporting code should check that a key exists and should not read a missing field as zero users. The endpoint needs a Claude Enterprise plan and an API key with the `read:analytics` scope.